Someone with a general question, a piece of feedback or a partnership inquiry can either write to commercial@kensho.com or open an issue on GitHub. These are the channels given for reaching the makers of the S&P Global plugin, which supplies pre-built skills grounded in S&P Global data. The issue goes in the repository that hosts the plugin, Anthropic's anthropics/financial-services.